**Will my nightly job trample what admins add by hand?**

*The job sends our own write access list to a Claude Tag Bundle. Meanwhile, people add repos in claude.ai.*

It will, unless it merges first. Update Bundle Repositories in the Claude Tag API (beta, for Claude Enterprise organizations only) replaces a list instead of appending to it. Every entry missing from a list you send is removed, including one a person added in claude.ai. Order, letter case, and repeats are ignored. A list that you leave out of the JSON body stays untouched, so a job that sends only `repositories` doesn't alter `read_only_repositories`. Have the job read the current list with Get Bundle Repositories, merge in the entries to keep, and then send the result.